**`auto_raise` in `SpendSummary`**

`auto_raise` in the Claude API's `SpendSummary` object is the automatic raise of the limit that `spend_limit_id` identifies. It is `null` unless two conditions both hold: `source` is the member's own per-user limit (type `user`), and that limit has an automatic raise. A non-null example value looks like this:

```json
{
  "expires_at": "2019-12-27T18:11:19.117Z",
  "reverts_to": {
    "amount": "50000",
    "type": "amount"
  },
  "spend_limit_increase_request_id": "spend_limit_increase_request_id"
}
```